**Execution transcripts and outlier evals**

An execution transcript is the full log of what the model did during one run of an Agent Skill eval (a test case with a prompt and expected output). It is the thing to read when an eval is a time or token outlier. If, for example, one eval takes 3x longer than the others, the transcript lets you follow the run and locate the bottleneck. Check for such outliers after computing the benchmarks, since aggregate statistics can hide them.